**Q: Claude Code on Microsoft Foundry won't authenticate. I get "Failed to get token from azureADTokenProvider: ChainedTokenCredential authentication failed". What now?**

You have two fixes, and either one is enough. The first is to configure Microsoft Entra ID in the environment where the Claude Code CLI runs. With Entra ID, Claude Code gets tokens through the Azure SDK default credential chain, for example from an `az login` session, so there is no key to store.

The second is to use an API key. Open your resource in the Microsoft Foundry portal, go to **Endpoints and keys**, copy **API Key**, and set it:

```bash
export ANTHROPIC_FOUNDRY_API_KEY=your-azure-api-key
```

If you take the Entra ID route, your identity needs the `Foundry User` or `Cognitive Services User` role on the Foundry resource.